**`Waiting for API response · will retry in`**

`Waiting for API response · will retry in` is a Claude Code message that belongs to automatic retries. It says that Claude Code is waiting on a response from the API and will try again. If the message persists, stop treating it as an ordinary retry and troubleshoot it as a network problem.